**Q: Litigation Legal plugin for Claude: what's in it?**

Seven items appear under "What's included" on the Claude marketplace listing for Litigation Legal:

- `brief-section-drafter`
- `chronology`
- `claim-chart`
- `cold-start-interview`
- `customize`
- `demand-draft`
- `docket-watcher`

Four of them produce documents: brief sections, chronologies, element charts and demand letters come from `brief-section-drafter`, `chronology`, `claim-chart` and `demand-draft` respectively. Two concern setup, with `cold-start-interview` handling the initial interview and `customize` changing the litigation practice profile afterward. The last, `docket-watcher`, is described as a scheduled agent, and it watches court dockets for matters in the active portfolio.